`sso_login_*` activities, the SSO sign-in types in the Compliance API Activity Feed, are absent from the list of account-level activities, meaning those tied to a member's account with a `null` `organization_id`. `claude_user_settings_updated` is on that list, with an exception: some of these activities do have an `organization_id`. Such an activity belongs to the organization it names, and the account-level rules do not govern it.